# Decision guide: shaping the output of an Agent Skill script

A script in an Agent Skill's `scripts/` directory produces output that an agent has to read. Four questions settle how to deliver it.

**Which format should the data take?** Choose JSON, CSV or TSV ahead of free-form text. A whitespace-aligned table is hard to parse programmatically:

```
NAME          STATUS    CREATED
my-service    running   2025-01-15
```

The delimited version leaves no doubt about where each field ends:

```
{"name": "my-service", "status": "running", "created": "2025-01-15"}
```

Both the agent and standard tools such as `jq`, `cut` and `awk` can consume structured output, so the script can be combined with others in a pipeline.

**Is this line data or a diagnostic?** Write data to stdout. Write progress notes, warnings and other diagnostics to stderr. The agent then gets a parseable result without losing access to diagnostic detail.

**Could the result be large, and can it be split into pages?** Many agent harnesses cut tool output automatically once it passes a threshold (10-30K characters is an example range), which can drop critical information. In that case make a summary or a reasonable limit the default, and support a flag like `--offset` for fetching further portions.

**Is the result large but unsuited to pagination?** The alternative is to make an `--output` flag mandatory. Its value is either a file to write to or `-`, which is the agent's explicit opt-in to receiving the output on stdout.